**Predict the outcome: four thinking configurations on Claude Platform**

Thinking is Claude's reasoning ahead of its answer. Read each setup, decide what happens, and then check the result.

**Setup A.** A Messages API request includes `thinking: {"type": "disabled"}`.

*Result:* It depends on the model. Thinking is turned off if that model accepts the `disabled` value, and the setting isn't available for models that don't accept it. Lowering effort is the better first step in any case.

**Setup B.** A developer looks for a place to put the same setting in a Managed Agents agent definition.

*Result:* There is none. The definition has no `thinking` field, Managed Agents picks the configuration, and thinking stays on for every model. Effort on the agent's model is what can be tuned.

**Setup C.** A HIPAA-enabled organization sends this request to `/v1/messages` with the Python SDK:

```python
client = anthropic.Anthropic()

response = client.messages.create(
    model="claude-opus-5-6",
    max_tokens=16000,
    thinking={"type": "adaptive"},
    messages=[{"role": "user", "content": "Why might a sorted list still fail a binary search?"}],
)
```

*Result:* The use is permitted, because thinking on this endpoint is HIPAA eligible and the request doesn't involve thinking titles.

**Setup D.** The same organization repeats Setup C but adds the beta header `thinking-display-titles-2026-12-01`.

*Result:* The request returns a 400 error. That header is for thinking titles, short status lines shown while Claude thinks, and titles are the piece of the feature that isn't HIPAA eligible. Removing the header brings the request back to Setup C.